A yoga studio has asked Mateo, a freelance developer, to add group video classes to its Vue site by the weekend. He works alone, and the owner wants something members will recognize from Zoom calls.

The pre-built video UI guide in the Zoom plugin for Claude lists five conditions that point toward the Zoom Video SDK UI Toolkit, Zoom's ready-made video interface. It fits when video conferencing is needed fast ("hours, not weeks"), when Zoom-like UI consistency is wanted, and when there are no resources to build a custom video UI. It also fits when standard features are needed, namely chat, share, participants and settings, and when the solution should be framework-agnostic across React, Vue, Angular or vanilla JS. Mateo's deadline, his one-person team, the owner's request and the Vue codebase each match one of those conditions.